Having the model work out a calculation, instead of returning a bare number, guards against a specific mistake on Claude Platform. The mistake is an occasional miscalculation caused by skipped steps. It occurs with Claude Opus 5.6 under adaptive thinking when effort is `low` or `medium` and the request asks for nothing but the number.